**Response, tool and raw body categories of `otlpContentCapture`**

`otlpContentCapture` selects the content in the OpenTelemetry export of Claude Desktop on third-party (3P). Besides `userPrompts`, it accepts four categories:

- `assistantResponses` captures model response text, up to the content length limit.
- `toolDetails` captures tool input arguments, such as a web-search query string.
- `toolContent` captures tool output content, up to the content length limit, and requires traces.
- `rawApiBodies` captures inference request and response bodies, up to the content length limit. Claude Code always redacts Claude's extended-thinking content in them.